Ctrl+C, pressed once at an idle, empty Claude Code prompt, pauses Claude's automatic replies to artifact comments. Artifacts are live web pages the session published to claude.ai, and Claude Code v2.1.228 or later watches them so that Claude can answer comments without being asked. The pause covers every artifact your session is watching. It's temporary: replies start again after you send your next message.